**An endless loop and a flood of printed text**

Ravi hosts a bookkeeping assistant for small shops. One afternoon a script written by the model looped without ending and consumed the machine's memory. The next day another script printed an entire ledger, and all of it went back into the conversation. He has been killing processes by hand.

His app uses programmatic tool calling for the Model Context Protocol (MCP), where model-written code runs in a sandbox and calls MCP tools through the host. A host that implements it should add two safeguards.

First, it should set timeouts and memory limits on sandbox execution to prevent runaway scripts. Second, it should validate and truncate the sandbox's console output before feeding it back to the model, which typically sees `console.log` statements or a final return value.

Truncation alone does not prevent exfiltration, so Ravi's host should also review brokered calls as it reviews direct ones.